Gateway pods have to be deleted before the Helm release of a Claude Enterprise MCP tunnel stack is uninstalled. For an install named `mcp-tunnel`, set the replicas to zero:

```bash
kubectl -n mcp-tunnel scale deployment/mcp-tunnel --replicas=0
```

Then chain a 330-second wait to the uninstall with `&&`:

```bash
kubectl -n mcp-tunnel wait --for=delete pod --timeout=330s \
  -l app.kubernetes.io/instance=mcp-tunnel,app.kubernetes.io/component=gateway &&
  helm uninstall mcp-tunnel -n mcp-tunnel
```

Don't rerun these straight after a timeout. A pod may be stuck, and the command that shows it is `kubectl -n mcp-tunnel get pods`.